**How to set up Claude Duet**

Claude Duet is Anthropic's proactive agent for work: a standalone app that checks connected tools such as email and calendar and picks up tasks without waiting to be asked. It runs on Claude Opus 5.5 by default. As of Anthropic's December 10, 2026 announcement, it was available to Pro, Max, Ultra, and Team subscribers, except in the EEA, the UK, and Switzerland.

1. **Open the product.** Download the app for iOS, Android, or Mac. To use it on the web instead, go to claude.ai/duet.
2. **Connect your work tools.** Once you are in, link the tools you use for work.
3. **Rely on what your account already holds.** The memory, skills, plugins, and connected apps in your existing Claude account carry over, so Claude Duet has context on your work from the first message you send.
4. **Hand over one task.** Anthropic suggests picking one thing on your plate today and asking Claude to take it on.
5. **Keep your plan's limits in mind.** Whatever you do in Claude Duet falls under the same limits as Claude and Claude Code. A more complex job, such as building a financial model, can use more than a typical conversation does.

For further guidance, Anthropic pointed new users to its help center. The announcement also invited people to register for a live webinar showing Claude Duet in action, with the team that built it, scheduled for Thursday, December 17 at 11 AM PT.